# Design note: a grant-report skill on a Claude Team plan

**Goal.** Staff should get grant reports drafted in the organization's format without explaining that format in every chat.

**Choice of feature.** A Claude skill fits. Skills are packaged instructions and reference files that teach Claude how an organization does a specific task, and "draft a grant report in our format" is such a task. Memory is private to each person when the organization turns it on, whereas a skill can be shared.

**Contents.** The skill holds drafting instructions and a reference file with the report format. On Team and Enterprise plans, material placed in a skill gets the same treatment as anything else given to Claude. It isn't used for training by default. It is visible only where the skill is shared, and to admins by the limited routes that reach content.

**Governance.** Owners decide who can create, share and publish skills. The author therefore needs an Owner's settings to permit creating the skill and sharing it with the grants staff.

**Admin visibility.** Neither Owners nor Admins can browse staff conversations in the app, and that includes chats in which someone drafts a report. The Primary Owner, of whom each organization has one, can run the organization-wide data export of all conversations on both Team and Enterprise. Memory appears in organization data exports as well, even though colleagues can't see one another's memory.

**Consequence for the author.** Because a skill's contents are visible wherever it is shared, the reference file should contain only what its whole audience may read.